**Telling enrollment, course and user IDs apart**

Three kinds of identifier appear in Claude Academy enrollment data, and the opening characters show which is which. A value such as `user_01WxYzAbCdEfGhJkMnPqRsTu` names a user. One such as `acco_tk9do23ky8ac` names a course, and `acen_01HXYZABCDEFGH` names the enrollment that ties a member to a course. All three are returned by the Claude API's List Academy Enrollments endpoint. Calling it takes a Claude Enterprise organization and an Admin API key scoped `read:academy`, and it is unavailable to Claude Platform (Claude Console) organizations or when HIPAA readiness is enabled.